**So far I've assumed that the only way to provision Claude Managed Agents resources is a TypeScript script full of `create` calls. Is that still how people are supposed to do it?**

In-code creation works, but it is not the recommended path. The recommendation is to describe your agents and environments as files kept under version control and to sync them with `ant apply`, a command of the `ant` CLI.

Calls such as `client.beta.agents.create` and `client.beta.environments.create` are meant for cases where you must provision programmatically. If you do have such a case, run the create call during setup in production, never in the request path. Whichever way the agent is made, it persists, so your TypeScript application keeps its ID and supplies it each time it calls `client.beta.sessions.create`.